Kwame's deployment bot treats any extra message on a job launch as a failure and pages him. Last night it woke him over a note that his local commits differed from the pushed branch, although the job had launched fine.

His bot, written with the TypeScript Agent SDK, mixes up two fields in `WorkflowOutput`, the value the `Workflow` tool returns. The `warning` field is a non-blocking heads-up. One example is local git state diverging from the pushed branch that a cloud session will clone. The `error` field is different: it is set when the script fails its syntax check, and it means the run did not start despite the launched status.

```typescript
function report(out: WorkflowOutput) {
  if (out.error) throw new Error(out.error);
  if (out.warning) console.warn(out.warning);
}
```

Errors now raise an alert, while warnings only go to the log.